**Reserving the right to send output later**

To deliver a slow tool's output minutes after Claude asked for it, an application on the Claude Messages API has to say so in the call's very first answer. Writing "job started, results to follow" in `content` doesn't do it: with no `status` field, that block is a final result, and the call takes no late result afterward. Marking the block `completed` or `failed` closes the call too. The one setting that keeps it open, and so makes it an async tool call, is `status: "running"`.